**Q: Which log line should I grep for to be sure a renewed cert is live on our Claude Enterprise MCP tunnel? Also, a couple of my Helm pods show `Init`.**

The line is `TLS certificate reloaded`, in the `mcp-proxy` log. After you write the new files for a server certificate that you issued, it appears within 2 minutes. Look for it on each install, since each one gets its own copy of the files.

Your `Init` pods are the exception. If the pods are in `Init` on Helm, delete them so that they restart, and skip the log check.